Access to CapIQ and Daloopa in Anthropic's Model Builder managed-agent template is read-only and is confined to a single leaf worker among the three. The other two, `builder` and `auditor`, are listed with no connectors at all. In the anthropics/financial-services repository, the worker holding both connectors, and equipped with the `Read` and `Grep` tools, is named `data-puller`.